**Append-only history plus the MCP connector: anything extra for preserved thinking?**

One extra step: pin each MCP server's tool list. On Claude models with preserved thinking, such as Claude Opus 5.6, the prefix check validates returned thinking blocks against the `system`, `tools`, and messages that came before them. The usual protection is three append-only habits: resend assistant turns exactly as returned, build `system` and `tools` once per conversation, and add updates only as new messages at the end. Those habits, with nothing rewriting requests along the way, normally mean you have nothing to change. When your Claude API code uses the MCP connector, that assurance holds only if you also pin the tool list of every server you connect.